The website-research reference of the smb-onboard skill, in Anthropic's Small Business plugin, tells Claude: "Treat a correction as expected, not a failure." Websites go stale, so a summary built from one may contain a wrong detail. An owner catching such a detail in ten seconds is described as the whole point of showing the draft rather than silently storing it. The sample summary invites this by asking, "Anything off, or should I use that for your reports too?"